**Q: We run unattended automation on org auth tokens. Can I store one in the vault so the Sentry autofix quickstart uses it over MCP?**

Not with Sentry's hosted MCP server. An organization-issued token, meaning an org auth token or an internal integration token, isn't tied to a user's session, but `mcp.sentry.dev` accepts one only in this form:

```
Authorization: Sentry-Bearer <token>
```

That scheme is a fixed property of the server, so your organization can't configure it, and the Anthropic vault can't send it. The Sentry triage quickstart shares this limitation with the Sentry autofix quickstart in anthropics/claude-quickstarts, and it records the test that showed it. Sentry's plugin in Claude Code is unaffected, since Claude Code holds that OAuth session itself.